**Q: What do I type to get Claude to make a skill for me?**

Open a new chat with Claude and state what you want the skill to do. A skill is a playbook that teaches Claude one of your workflows, and you can ask for one in ordinary language. Two openers that work as models:

- "I want to create a skill for quarterly business reviews"
- "I need a skill that knows how to analyze customer feedback"

Swap in your own task. You don't need a complete plan before you begin: if you are unsure what else to include, ask Claude for guidance in the same conversation.